`OTEL_LOG_RAW_API_BODIES` makes Claude Code log raw Anthropic Messages API request and response bodies, which can contain the system prompt, every prior turn, and tool results. In Code Mode these bodies have a gap: they can lack output that code read but didn't return to Claude. As a result they don't necessarily show everything that `OTEL_LOG_TOOL_CONTENT` (tool content in trace spans) or `OTEL_LOG_TOOL_DETAILS` (tool arguments and parameters) can send to the OpenTelemetry backend.

```bash
# In Code Mode, these bodies can omit output that code read but didn't return to Claude
export OTEL_LOG_RAW_API_BODIES=1
```